A developer prototyping an expense checker wants the agent to pull everyone's spending first and then look up special allowances as a follow-up step. He wonders whether he must hard-code the list of people for that second lookup.

The Claude Cookbook tutorial on Programmatic Tool Calling (November 24, 2025) shows Claude choosing those inputs through regular tool calling on the Claude API. In that run, claude-sonnet-4-6 received Q3 expenses for eight engineers, ENG001 through ENG008. It then called `get_custom_budget` for only six: ENG001, ENG003, ENG005, ENG006, ENG007 and ENG008. ENG002 and ENG004 got no call. The tool is part of the tutorial's mock expense API and checks whether an employee has a custom travel budget in place of the standard $5,000 quarterly limit. Each call took an input like this:

```json
{
  "user_id": "ENG005"
}
```

Making that selection meant reading 51,744 input tokens.